**Two kinds of item in a memory listing**

Code that walks through a memory store listing from the Claude API should be ready for two item types. Ordinary entries are `memory` objects. If the `depth` query parameter was set, `memory_prefix` markers can appear too, rolling up deeper memories into a directory entry. The server determines the ordering, which is stable, and each response covers a single page. These items make up the `data` array returned by the beta List Memories endpoint.